**Saving a Skill-generated file locally in Python**

Putting a spreadsheet or other document from an Agent Skill onto your disk takes a name and the content, and the Claude Files API provides each through a separate call. Start from the `file_id` that the Messages API response returned for the file. One request looks up the filename, another retrieves the content, and a last method call writes it out. With the Anthropic Python SDK:

```python
meta = client.files.retrieve_metadata(file_id=file_id)
content = client.files.download(file_id=file_id)
content.write_to_file(meta.filename)
print(f"Downloaded: {meta.filename}")
```

The two API calls are `retrieve_metadata` and `download`, and the saving step is `write_to_file`.